**We work in financial services. My understanding is that reg-gap-analysis gives us a plan, but we still carry out the fixes ourselves and still need specialist counsel. Have I got that right?**

Yes, on both points. The reg-gap-analysis skill in the ai-governance-legal plugin of Anthropic's claude-for-legal repository says of itself: "It doesn't implement fixes. It plans them." Its output is a gap list and a remediation plan with owners and deadlines, and carrying out the fixes falls outside the skill. It also does not substitute for sector-specific legal counsel where specialized knowledge is required. The two examples it names are healthcare AI and financial services model risk management, so your sector is one it mentions directly.